`auto`, a permission policy for the Claude Managed Agents agent toolset (Go SDK 1.72.0 or later), means that some tool call in a session may halt until the developer approves it. The reply comes from the loop that streams the session's events. Two rules govern that reply. If no person is watching the run, the loop answers `deny`. And the loop is never written to send `allow` for every call that pauses.